**Starting a Zoom session and reacting to its events**

An app that wants to run code when a Zoom video session is joined or closed passes a function to the Zoom Video SDK UI Toolkit. The Zoom plugin for Claude shows this by logging `'Joined'` through `uitoolkit.onSessionJoined()` and `'Closed'` through `uitoolkit.onSessionClosed()`. Entering the session takes two arguments, the element to render into and the session config, which go to `joinSession`:

```javascript
uitoolkit.joinSession(container, config);
```